`Create`, `Retrieve` and `ResultsStreaming` are the three methods on `client.Messages.Batches` that a Claude Message Batches workflow calls, in that order, in the Anthropic C# SDK. `Create` submits the requests. `Retrieve` checks the batch's status and is repeated until processing has ended. `ResultsStreaming` then reads the result of each request.

```csharp
// batchParams is a BatchCreateParams
var batch = await client.Messages.Batches.Create(batchParams);

while (batch.ProcessingStatus != "ended")
{
    await Task.Delay(TimeSpan.FromSeconds(60));
    batch = await client.Messages.Batches.Retrieve(batch.ID);
}

await foreach (var item in client.Messages.Batches.ResultsStreaming(batch.ID))
{
    Console.WriteLine(item.CustomID);
}
```